Tunnel clients are the pods and hosts that connect to an MCP tunnel in Claude Enterprise. Across all installs of the tunnel, they should total at most three, or one can be refused. The count matters when you change the certificate option, because the second install that carries the new option adds to it. If you have two added hosts, remove one added host before you add the second install.